Withdrawing an invitation that went to the wrong person uses the verb `delete` in the Claude Admin API, not `remove`, which is the verb for organization members. Invitations are their own resource, separate from members, and they can also be created and listed. In SDK releases from August 26, 2026 on, the Python calls are `client.beta.organization.invites.create`, `.list` and `.delete`. The CLI form is `ant beta:organization:invites create|list|delete`, and the REST path is `/v1/organizations/invites`.